# Questions and answers on denying MCP servers in Claude Code

**Does an empty `deniedMcpServers` array block everything?**
No. `deniedMcpServers` is Claude Code's list of MCP servers to block, and it has an effect only when it contains entries. Left unset, which is the default, or set to `[]`, it blocks no server.

**What does an entry look like?**
Each one is an object with a single key, the same format that the allowlist `allowedMcpServers` uses:

```json
{
  "deniedMcpServers": [
    { "serverUrl": "https://mcp.example.com/*" },
    { "serverCommand": ["node", "server.js"] },
    { "serverName": "claude.ai Slack" }
  ]
}
```

`serverUrl` targets HTTP and SSE servers by URL and accepts `*` wildcards. `serverCommand` targets a stdio server by the exact command and arguments that launch it, so the same server still loads under a different command. `serverName` fits either type and matches the user-assigned label exactly, without expanding wildcards.

**Why may the third entry contain a space and a dot?**
The denylist accepts any non-empty `serverName` that has no whitespace at the start or end. That makes it possible to block a claude.ai connector by display name, here the Slack connector listed as `claude.ai Slack`. Display names can change, so the entry is not a security control.

**Is there a single switch for claude.ai connectors?**
Yes. `disableClaudeAiConnectors` turns off all the claude.ai connectors that Claude Code fetches itself.

**We set `allowManagedPermissionRulesOnly`. Is MCP access now locked?**
It is not. That key governs permission rules and leaves the MCP allowlist unenforced. Restricting the allowlist to managed settings takes `allowManagedMcpServersOnly: true`, set together with `allowedMcpServers` in a managed settings source.